**Plugin name and `displayName` in Claude Code**

The name of a Claude Code plugin is the identifier by which users install, enable, and configure it, written as `name@marketplace`, where the marketplace is the JSON catalog listing the plugin. For that reason the name should be treated as permanent. It should also be kebab-case, lowercase words joined by hyphens as in `deploy-helper`, because `claude plugin validate` warns on other forms. The label that users see is a separate field, `displayName`, set in `plugin.json`:

```json
{
  "name": "deploy-helper",
  "displayName": "Deploy Helper"
}
```